Screenshots for a solar-proposal tool's help center don't match. One installer's setup began with a list of companies to choose from, and another's jumped past it, although she says she belongs to two organizations.

Both were approving Linked billing, a Claude API beta that lets a customer's Claude organization pay for an app's usage. The **Select an organization** screen depends on how many Claude Platform organizations the person belongs to. With only one, the approval page skips it. An organization that has just a Claude subscription isn't counted, which would explain the second installer if one of her two is of that kind.

Someone in several Claude Platform organizations can get the screen even when only one of them can link. The screen then lists the organizations that can't link as well.